**How to get a Zoom RTMS bot past the webhook wait**

These steps follow the RTMS Bot guide in the partner-built Zoom plugin for Claude. RTMS stands for Real-Time Media Streams, and an RTMS bot learns where to connect from the `meeting.rtms_started` webhook. The guide's architecture has no polling fallback, so the bot depends on that webhook. The example bot triggers RTMS and then waits:

```javascript
await triggerRTMSStart(MEETING_ID);
const rtmsInfo = await waitForRTMSWebhook(MEETING_UUID);
```

If `waitForRTMSWebhook()` times out, work through the guide's list in order.

1. Confirm that the endpoint receiving the webhook uses HTTPS and can be reached publicly.
2. Open Event Subscriptions in Zoom Marketplace and make sure `meeting.rtms_started` is enabled.
3. Establish that RTMS really started, either by looking at the Zoom client or by reading the REST API response.
4. If the meeting begins later than expected, raise `webhook_wait_timeout_ms`.
5. Test webhook delivery with a POST request to the endpoint:

```bash
curl -X POST YOUR_WEBHOOK_URL
```

After the webhook is received, the bot connects to the signaling WebSocket and performs a handshake. Should that connection close immediately after the handshake, the guide lists two checks that concern values coming from Zoom. Compare the bot's `WEBHOOK_SECRET_TOKEN` with the configuration in Zoom Marketplace, since the two must match. Then check whether the signaling URL has expired. That URL has a short TTL (time to live), so it stays valid only briefly.